**A conversation about needing the Files API on Foundry**

Priya's service calls Claude Opus 5.5 through Claude in Microsoft Foundry. Her deployment is Hosted on Azure, where requests that use the Files API return `400 Bad Request` by design. She asked Tomas how to get onto Hosted on Anthropic, the other hosting option, which supports the Files API and also offers Claude Opus 5.5.

**Priya:** What does the move involve?

**Tomas:** Three steps. Create a new deployment of the Hosted on Anthropic version of the model. Change your application so that `model` carries the new deployment's name. After traffic has moved over, delete the old deployment.

**Priya:** Does the new one need its own Foundry resource?

**Tomas:** It can live in your current resource or in a new one. If you stay in the current resource, the endpoint URL and the authentication remain as they are. If you create a new resource, you also have to point the application's endpoint and credentials at it.

**Priya:** Then I'll reuse the resource. Suppose my first call returns `Deployment not found`.

**Tomas:** That error and `Model not found` have the same checks. Confirm that you really deployed the model. Confirm that `model` holds the deployment name. The default name is the model ID, `claude-opus-5-5` in your case, but a custom name chosen in the Foundry portal is what the request must use. Then check that the model or deployment is available in your Azure region.

**Priya:** Our Go worker calls it too.

**Tomas:** In Go and C# the field is spelled `Model`, and it takes the same deployment name.